**Q: I assumed "Subject" on the Claude Tag custom connector form was just a label, so I left it blank. We only want Drive and Calendar. Does it matter?**

It matters for your case. On a Claude Tag Google connector that uses a GCP service-account key, **Subject** is not a label. It takes the email address of a user to impersonate via domain-wide delegation.

The field is marked optional, but you should set it for Google Workspace data, meaning Drive, Calendar, Gmail, and Docs. The service account also needs domain-wide delegation configured in your Google Admin console for that data. The connector's label belongs in the separate **Name** field, with a value such as `Google Workspace`.